**Requests that `allowedEgressHosts` doesn't govern**

Setting `allowedEgressHosts` and tool policies in Claude Desktop on third-party (3P) doesn't cover every network request tied to a conversation. Some code sees the conversation's prompts and tool results, executes as the user on the device rather than inside the sandbox, and sends its own requests free of those controls. That code is a hook's command or a mod's code, supplied by a plugin that the conversation loads.